**Q: I read about `response_inclusion` for Claude's web tools. What is it for, and which tool versions have it?**

It drops consumed result blocks from the API response, which is meant for agentic workflows that use web search or web fetch. The parameter arrived on June 11, 2026 together with one new version of each tool:

- Web search tool: `web_search_20260318`
- Web fetch tool: `web_fetch_20260318`

Neither version needed a beta header. The suffix `20260318` is part of the identifier and differs from the June 11 release date, so copy the strings exactly. If your agent uses both tools and you want the parameter on each, move both to these versions.